A JSON syntax mistake in `hooks/hooks.json` can keep a Claude Code plugin's hooks from loading, with a message such as `Hook load failed` in the `/plugin` **Errors** tab. If you build plugins, you can find that kind of mistake ahead of publishing. Point the validation command at the plugin's directory from your shell:

```shell
claude plugin validate <plugin-directory>
```